**Telling Claude which Agent Skills it may use**

A developer who wants Claude to build a slide deck through the Messages API first has to name the Agent Skill, a package of specialized expertise, that Claude is allowed to draw on. That choice is made per request, in a list called `skills` nested inside the `container` parameter. Code execution is enabled separately in `tools`, because Skills depend on it. These two Python SDK arguments offer Claude Anthropic's `pptx` Skill for PowerPoint:

```python
container={
    "skills": [{"type": "anthropic", "skill_id": "pptx", "version": "latest"}]
},
tools=[{"type": "code_execution_20260521", "name": "code_execution"}],
```